**Labels landing on the wrong tickets**

After an overnight bulk run, a bug tracker shows "typo in footer" marked critical and a checkout crash marked cosmetic. The Java code kept a list of tickets and paired the first answer with the first ticket, the second with the second, and so on.

Claude's Message Batches API, which processes requests asynchronously, returns results in any order. Position says nothing about which request a result belongs to. Each request carries an identifier set with `.customId(...)` when the batch is built, and each result returns it through `customId()`. Using the ticket number as that identifier makes the match direct.

```java
try (StreamResponse<MessageBatchIndividualResponse> results =
        client.messages().batches().resultsStreaming(batch.id())) {
    results.stream().forEach(response -> {
        String ticketId = response.customId();
        response.result().succeeded().ifPresent(ok ->
            ok.message().content().forEach(block ->
                block.text().ifPresent(text ->
                    System.out.println(ticketId + ": " + text.text()))));
    });
}
```